An insurance startup's developer lets users upload scanned forms and PDFs, and she wants to hide the upload button when the selected Claude model cannot read them. Her current approach is a hard-coded list per model. The Claude API's beta Models API exposes a `capabilities` object on each model in `GET /v1/models` that can drive this.

The object maps capability names to details containing a `supported` boolean, and it always includes keys for every known capability. Among them are `image_input` (image content blocks), `pdf_input` (PDF content blocks), `citations` (citation generation), `batch` (the Batch API) and `structured_outputs` (structured output, JSON mode and strict tool schemas). An excerpt of such an object looks like this:

```json
"capabilities": {
  "batch": { "supported": true },
  "citations": { "supported": true }
}
```

The whole `capabilities` value can be `null`, so she checks that first.